Tomás, a game developer, customized the line of information that Claude Code displays in his terminal. One morning it shows his studio's text instead, and he suspects his settings file broke.

His file is fine. An administrator set `statusLine` in the JSON of the Enterprise Admin Console, which requires Claude Code 2.1.336 or later. A console status line shows in place of the developer's own status line, and it also replaces one from the Claude Code managed settings on the computer.

If the console sets no status line, the one from the computer's managed settings shows. Versions before Claude Code 2.1.337 are the exception: there the computer's status line doesn't show even when the console sets none. Tomás won't find either line in the VS Code panel, which has no status line.